For a website to adapt to each visitor, Netomi wants every page and every interaction interpreted against the brand as a whole. It does this by mapping what the brand sells, publishes, permits, and does (its products, content, policies, and actions) into a structured graph that also records how those items relate. Netomi calls that graph its digital world model. According to Founder and CEO Puneet Mehta, it is the second of the three technologies on which Netomi's Agentic Digital Experience (ADX) product rests.